The lite eval report is the smaller of the two report forms in the `/claude-api hillclimb` workflow, and it shows only the primary metric. Guardrail columns, performance columns, `$/run` and `spend` do not appear in it. A run that uses the lite report therefore relies on the markdown status table, the one-row-per-round record, to carry those columns.